**Sending archived chats through a new set of credentials**

After a company reorganizes its Claude Platform accounts, its archive of Claude Fable 5.2 conversations may get replayed from an account that never generated them. The earlier reasoning doesn't carry over in that case, because the Claude API removes Claude Fable 5.2 `thinking` blocks produced by another account. To keep them, route every archived conversation by origin: use the producing account, or an account linked to the producing one.